# Design note: three MCP terms in Claude Code

An MCP server can show up in Claude Code under different names. This note separates three terms so that a team can describe its setup accurately.

## Connector: defined by where the server was added

A connector is an MCP server added to your claude.ai account instead of being configured in Claude Code. Sign in to Claude Code with that account, and your connectors are listed in `/mcp` next to the servers you added locally. Organizations can also provision connectors and set per-tool controls on them.

## Channel: defined by what the server does

A channel is an MCP server that pushes events into your running session. Its purpose is to let Claude react to things that happen while you're away from the terminal. A channel can be two-way, in which case Claude reads the inbound event and answers through that same channel. Channels are in research preview, which includes Telegram, Discord, and iMessage.

## The `command` field: how a stdio server starts

The entry for a stdio MCP server has a `command` field, which specifies the executable Claude Code launches to start the server. Despite the name, this field is unrelated to the commands you type in the prompt as `/name`. A `claude` CLI subcommand such as `claude mcp add` is another separate use of the word, also unrelated to prompt commands.

## Choosing the right term

If someone sees a server in `/mcp` that they added on claude.ai, it is a connector. If a server delivers a Discord message into a live session, it is a channel.